**Managing API keys is not enough to provision an Admin API key**

A member of a Claude Console organization may handle API keys every day and still be unable to create a Console Admin API key. The `developer` role covers the playground and API key management, and `billing` covers the playground and billing details. Neither one lets the member provision an `sk-ant-admin...` key or sign in with the `org:admin` scope, two ways of authenticating to the Admin API for programmatic organization management. Both steps require the member to hold the `admin` organization role.